**Rolling out Claude Code to a team on Claude Platform on AWS: how do I stop models changing under everyone?**

*We have about forty developers going onto Claude Code through Claude Platform on AWS. I'd hate for the whole group to land on a different model one morning. Can I control when that happens?*

Yes. Pin the model IDs explicitly, so that a new release doesn't shift the entire team in one go. There is one environment variable for each model family:

```bash
export ANTHROPIC_DEFAULT_FABLE_MODEL=claude-fable-5
export ANTHROPIC_DEFAULT_OPUS_MODEL=claude-opus-4-8
export ANTHROPIC_DEFAULT_SONNET_MODEL=claude-sonnet-5
export ANTHROPIC_DEFAULT_HAIKU_MODEL=claude-haiku-4-5
```

The values are the same IDs that the direct Claude API uses, since Claude Platform on AWS shares them. Without pins, aliases such as `opus` follow Claude Code's built-in defaults for this provider.